**I only got part of a role's permissions back from the Claude API. I figured I'd send `page=2` for the rest, right?**

The `page` parameter on List RBAC Role Permissions (Claude Enterprise organizations only) takes a cursor from the previous response, not a page number. When a response shows `"has_more": true`, more permissions exist beyond the current page, and `next_page` holds an opaque string such as `"eyJjdXJzb3IiOiAicmJhY19yb2xlXzAxIn0"`. Pass it as the `page` query parameter:

```bash
curl "https://api.anthropic.com/v1/organizations/rbac_roles/$RBAC_ROLE_ID/permissions?page=eyJjdXJzb3IiOiAicmJhY19yb2xlXzAxIn0" \
    -H 'anthropic-version: 2026-10-21' \
    -H "Authorization: Bearer $ANTHROPIC_API_KEY"
```

Repeat with each new `next_page` value until `has_more` is false. To make fewer requests, raise `limit`, which defaults to `20` and ranges from `1` to `1000`.